**Q: Once our Owner archives the MCP tunnel in Claude Enterprise, its tokens get revoked automatically, don't they?**

They don't. Archiving leaves the tokens unrevoked, so revocation is a separate action, and it belongs before the archive.

Ask an Owner or Primary Owner to open the tunnel's page from **Organization settings > Tunnels** in claude.ai and work in this order:

1. In the **Connect tokens** section, open the three-dot menu of each token and select **Revoke**.
2. Do the same for every token in the **Setup tokens** section.
3. Select **Archive** in the three-dot menu at the top of the page.

Both token sections need attention, and each token is revoked individually from its own menu.